**Where do I host a Claude Code channel server? I was about to deploy mine to a cloud VM and point Claude Code at its address.**

Skip the VM. A channel server, the MCP server that pushes outside events into a Claude Code session, runs on the same machine as Claude Code. Claude Code starts it as a subprocess and talks to it over stdio, meaning standard input and output, so there is no remote address to point Claude Code at.

The server's job is to be the bridge. On one side it deals with external systems, such as a chat platform or a webhook sender, and on the other it hands events to the Claude Code session. Channels are in research preview, and Team and Enterprise organizations must enable them explicitly.